A graduate student in a materials lab wants to run `terraform apply` to create a Claude agent on Amazon Bedrock, and wonders whether the way she signs in to AWS matters. It does.

The `anthropic_beta_bedrock_agent` resource in the Anthropic Terraform provider creates a Claude Managed Agents agent on Amazon Bedrock. Its `execution_identity` argument is required and holds an IAM role that the agent's sessions can take when a create-session request names no role. Only a caller that signs in as an IAM role can send a role in that field. Since Amazon Bedrock refuses a create-agent request without a role, only a caller signed in as an IAM role can create an agent at all. The student has to sign in as an IAM role before applying her configuration.